An iteration of the Ralph Loop plugin for Claude Code follows a fixed sequence. Claude receives the same prompt as before, works on the task by modifying files, and then tries to exit. A stop hook, the part of the plugin that intercepts exit attempts, catches the exit and feeds the same prompt again. Claude then sees its previous work in the files and keeps improving it iteratively until completion.